**Q: To keep my history tidy, I strip the thinking out of Claude's replies before sending tool results back. That's harmless, right?**

On Claude Sonnet 5.5, don't do that. Thinking blocks carry a signature and are bound to the conversation so far. Earlier assistant content must therefore go back unchanged on each follow-up request, and that includes both `thinking` blocks and `redacted_thinking` blocks.

The simplest approach in the Anthropic Python SDK is to append the whole assistant turn exactly as received, then add your `tool_result` blocks in a user turn:

```python
full_conversation.append({"role": "assistant", "content": response.content})
full_conversation.append({"role": "user", "content": tool_results})
```

Here `response` is the previous Messages API response, `full_conversation` is your message list, and `tool_results` is the list of results for that turn's tool calls.